**Worked example: reading the address in a thinking-signature error**

An agent built on the Claude API runs Claude Opus 5.6 and sends the whole conversation, thinking blocks included, on every turn. Assistant turns with thinking blocks sit at `messages.1`, `messages.3`, `messages.5` and `messages.7`. To save space, the harness (the code that assembles each request) shortens the text of `messages.2`. The next call returns a 400:

```
messages.3.content.0: Invalid `signature` in `thinking` block. The block is bound to a different conversation. Remove the block, or set `thinking.block_binding.prefix_mismatch_behavior` to "drop_block".
```

*Step 1: interpret it.* This is the preserved-thinking check, also called the history-editing check, and every account on Claude Opus 5.6 is subject to it. It fires when the system prompt, the tool list or an earlier message is no longer what it was when the thinking block was generated. Here the shortened message is the cause.

*Step 2: read to the end.* If the request lacked the beta header for the `block_binding` setting, the error adds a sentence that names the header. It may also add a sentence identifying the first message that changed, but that sentence is optional.

*Step 3: choose what to remove.* The named block goes, together with all thinking blocks that follow it: those in `messages.3`, `messages.5` and `messages.7`. The block in `messages.1` can stay. The rule is wider for a history containing `role: "system"` messages or two consecutive messages with the same role; there, all thinking blocks must be removed, `messages.1` included.

*Step 4: send it once more.* One retry with the stripped history is the recovery.

*Step 5: remove the cause.* The shortening step would trigger the error again later, so the harness is changed to leave the system prompt, tools and past messages untouched once thinking blocks exist.